**Three servers, heavy workflow traffic. Is 4 vCPUs and 8 GiB a total to split across them?**

No, it is a per-server figure. Dynamic workflows (beta) on self-hosted Claude Managed Agents let an agent write a script that starts many agents. With `scheduler.max_concurrent_turns` at its default, each server runs up to 128 of those workflow agents at once. When your runs often come close to that number, every server should have 4 vCPUs and 8 GiB of memory of its own. Three servers therefore means 4 vCPUs and 8 GiB three times over. If you use the Files API, add 1 GiB of memory to each server as well.